**Q: New here, sorry if this is obvious. When I switch computers, will Claude forget everything it remembered about me? Do I have to turn something back on?**

Your memory moves with you. In Claude Desktop connected to Claude for Government, the export zip file includes your memory and some app preferences, and these need no step on the new computer. Only some preferences are included, so not every setting will carry over.

When Claude Desktop asks whether the file is your own export, click **Import as my own**. The import replaces nothing, so a memory note that already has the same name on the new computer stays as it is.